While wiring up a client's video portal, a freelance integrator reaches a Zoom endpoint called "Channel actions" and spends ten minutes hunting for a permission string with the word "actions" in it. There isn't one. In the granular OAuth scopes reference that ships with the oauth skill of the partner-built Zoom plugin (anthropics/knowledge-work-plugins), which maps each Zoom API endpoint to its scopes, the Zoom Video Management "Channel actions" endpoint has no scope of its own. It is listed with the same pair as "Update channel":

```
video_mgmt:update:channel
video_mgmt:update:channel:admin
```

Her scope list for the portal already included the update scope because the portal edits channels, so the "Channel actions" row adds no new string to it. She writes both endpoint names next to the same entry in her notes.